**`name`, `description` and `phases` on `workflow_run.created` (Claude Managed Agents, beta)**

`workflow_run.created` describes a new workflow run, the background work that a Claude Managed Agents session's agent starts. `name` is the name the agent wrote, passed on unchanged, or one that the server assigned. `description` is the agent's text as written, or `null` when it supplied none. `phases` is an array of the phases that the run's plan declares, in the plan's order, and the array can be empty. Every phase has a unique `id`, a `name`, and a `description` that is `null` if the agent gave none.